ChatAndBuild, a no-code AI app platform built on Claude, reported discovering that users working in dense languages like Japanese could express complex application requirements in 40-60% fewer tokens than English equivalents. In Anthropic's case study, CEO Christel Buchanan gave an example: "What takes 200 tokens to describe in English might only require 80-100 tokens in Japanese due to the language's information density."